**Q: I'm new to Claude plugins and I've been looking at Pyvar Regulatory. I assumed that its calculations are all bundled inside the plugin and run offline. Have I got that right?**

No, the Claude marketplace listing describes something different. Under "What's included", the Pyvar Regulatory plugin shows one item, labelled as a skill and named `pyvar-regulatory`. Its description begins: "Run pyvar's 30 regulatory-capital functions on the live pyvar.com API". So the 30 functions belong to pyvar, and the skill runs them on pyvar's live API at pyvar.com. The plugin's title is Pyvar Regulatory, while the included skill uses the lowercase, hyphenated name `pyvar-regulatory`.